**Where an Agent Skill's pass/fail checks are stored**

To require that a chart-making Agent Skill produces an image, shows exactly 3 months, labels both axes and mentions revenue, write each requirement as a plain string. The strings belong to the individual test case, which already has `id`, `prompt`, `expected_output` and `files` fields. Add them to that test case in `evals/evals.json` under the key `assertions`:

```json
"assertions": [
  "The output includes a bar chart image file",
  "The chart shows exactly 3 months",
  "Both axes are labeled",
  "The chart title or caption mentions revenue"
]
```